# How to fetch effective spend limits for a Claude Enterprise organization

The List Effective Spend Limits endpoint of the Claude API reports, for each member of an organization, the spend limit that applies and the amount spent so far in the current period. It is supported for Claude Enterprise organizations only, not for Claude Console organizations.

**Step 1: send the request.** The call is a GET with no body, and none of its query parameters is required:

```bash
curl https://api.anthropic.com/v1/organizations/spend_limits/effective \
    -H 'anthropic-version: 2026-10-21' \
    -H "Authorization: Bearer $ANTHROPIC_API_KEY"
```

Two headers appear in this command. `Authorization` carries the key from the `ANTHROPIC_API_KEY` environment variable as a bearer token, and `anthropic-version`, an optional header, is set to `2026-10-21`.

**Step 2: read the envelope.** An HTTP 200 reply is a JSON object with two top-level fields. `data` is an array of spend summary rows, and `next_page` is a cursor that is either a string or `null`. To fetch the following page, pass the `next_page` value back in the `page` query parameter.

**Step 3: read each row.** The endpoint returns one row per member and period for which the member resolves a limit. Every row has nine fields:

- `actor`: the user or scoped Admin API key that the row describes
- `amount`: the effective limit, or `null` when no limit applies for this period
- `auto_raise`: details of an automatic raise, or `null`
- `currency`: the ISO 4217 code of the billing currency
- `period`: `"daily"`, `"weekly"` or `"monthly"`
- `period_to_date_spend`: spend so far in the current period
- `scope`: a scope object, such as one of type `user` that selects a single member
- `source`: the scope from which the limit was inherited
- `spend_limit_id`: the ID of the limit